**Making your own key available to Anthropic**

An encryption key that you control starts its life outside Anthropic, in your own key management service. Once it exists there, you register it with Anthropic so that it can be selected for a workspace that uses Enterprise Frontier Safeguards (beta) on Claude Platform. Registration of this customer-managed key happens under **Encryption keys**. To get there, open platform.claude.com/data-controls/retention in the Claude Console and choose **Organization** at the top. Your storage bucket is added on that same page, which is named Data retention.